# Review notes on an Enterprise rollout plan for Claude Science

An Enterprise admin drafted five assumptions for moving members from the standalone Claude Science app to Claude Science (beta) in Claude. Each needs a correction.

**"The app was enabled, so Claude Science is already on."** It isn't. Go to **Organization settings > Claude Science**, select **Set up**, and follow the steps. The network access choice there applies organization-wide and usually starts on.

**"We'll add the permissions to an existing custom role to reach only the scientists."** They do need **Chat**, **Code execution and file creation**, and **Chat and Cowork unified** in **Organization settings > Roles**, but changing a role changes it for all its holders. Make a new role and assign it to a scientists-only group, whose members keep their other permissions. If you limit models or effort by role, set those limits again on the new role's **Models** tab, since it starts with every model the organization has.

**"Plugins will work after set-up."** This organization limited the app by role, so **Only certain groups** is preselected. If it stays selected, no connectors are added, and plugins remain off until groups are added at the end of set-up. Groups can also be added afterward with **Set access**, next to each set of plugins in **Organization settings > Claude Science**.

**"Members can save their own API keys."** For sites that plugins list, this requires **API keys for plugins** in **Organization settings > Capabilities**. The keys apply only to code running in the cloud.

**"Without Chat and Cowork unified, there's no Claude Science."** Claude Science for Cowork is the alternative. It has fewer features and takes the place of enabling that setting and running the standard **Set up**.